**Checklist for the attorney reviewing an `/oss-review` draft**

Outputs of the ip-legal plugin in Anthropic's claude-for-legal repository are drafts for attorney review. This checklist covers the memo produced by its `/oss-review` open source license skill.

**Structure.** The template's parts should appear in order:
- [ ] Work-product header
- [ ] Review date, scope and deployment model
- [ ] Two-sentence bottom line saying whether this can ship and what must happen first, with counts by classification and severity and the named approver
- [ ] Top-of-memo flags
- [ ] Per-package blocks grouped by severity
- [ ] Jurisdiction note
- [ ] Outbound check, if applicable
- [ ] Approval routing from the practice profile

**Citations.** Each citation to a license text, court decision or steward guidance should carry a tag showing where it came from.
- [ ] Tags such as `[OSI]`, `[SPDX]`, `[FSF]`, `[SFC/SFLC]` and `[Westlaw]` are present, with the MCP tool name used for connector results
- [ ] License text read directly from the repo is marked `[user provided]`
- [ ] Web results show `[web search — verify]`, and recall from training data shows `[model knowledge — verify]`
- [ ] No tags were stripped or collapsed, which the skill forbids; `verify` citations carry higher fabrication risk

**Research gaps.** Under the "No silent supplement" rule, a query to the configured legal research tool that returns few or no results means Claude is to report what it found and stop.
- [ ] No gap was filled from web search or model knowledge without asking
- [ ] The four options were offered: a broader query, a different research tool, a tagged web search, or flagging the point as unverified and stopping
- [ ] A lawyer made the decision on accepting lower-confidence sources